Omni has a dedicated Slack channel for Claude-generated prototypes, and everyone contributes to it, including senior technical staff, according to "The Claude Code guide for startups" (August 20, 2026). The guide says Omni also practices "everyone talks with customers," a corollary of its "everyone ships" principle. Chris Merrick, Omni's co-founder and CTO, said the company deliberately puts engineers in front of customers because doing so closes the feedback loop faster.